**`alwaysLoad: true` (Claude Agent SDK, MCP server config)**

`alwaysLoad: true` on a Model Context Protocol (MCP) server's config makes Claude Agent SDK startup wait for that server's tools before Claude Code sends the init message. The first turn then has the tools at full schema, exempt from tool search deferral. The wait is capped at 5 seconds by default, adjustable in milliseconds with `MCP_CONNECT_TIMEOUT_MS`. A remote server with a cached tool list supplies its tools without connecting or holding startup.

```typescript
// TypeScript, inside options
mcpServers: {
  filesystem: {
    command: "npx",
    args: ["-y", "@modelcontextprotocol/server-filesystem", "/Users/me/projects"],
    alwaysLoad: true
  }
}
```